**Q: I've edited internal updates for years, and the hard part is always structure. How does Anthropic's internal-comms skill suggest organizing a newsletter?**

Its company newsletter guide, in the anthropics/skills repository, starts from the premise that the company is pretty big, at 1000+ people, with a variety of teams and initiatives. To make the update work well, it advises breaking the content into sections of similar things. The clusters it offers as possibilities are:

- {product development, go to market, finance}
- {recruiting, execution, vision}
- {external news, internal news}

These are examples, and the guide's list ends with "etc." It also asks Claude to try to make sure the different areas of the company are highlighted well.